`Login Error: Hostname/IP does not match certificate's altnames` can appear when a user signs in to the Claude for Government gateway from the Claude Code command-line tool (early access). The likely cause is a combination: the web proxy's address starts with `https://` and Claude Code is older than 2.1.307. Update Claude Code, then have the user sign in again. The Claude for Government setup as a whole requires Claude Code 2.1.336 or later, which `claude --version` in a terminal shows.